**Q: My understanding is that connecting a compensation data tool lets the HR plugin's /comp-analysis compare our bands with live market figures. Have I got that right?**

Yes. The skill, in Anthropic's anthropics/knowledge-work-plugins repository, uses the placeholder `~~compensation data` for that kind of connector. If one is connected, Claude is told to do two things: pull verified market benchmarks by role, level and location, and compare your bands against real-time market data. Both behaviors depend on the connector being in place. When no compensation data tool is connected, the skill falls back on web research, public salary data and whatever context you provide.